A cache pre-warm (a `max_tokens: 0` Claude API request) is a trade: a cache-write charge now for lower time to first token on the next real request. Three conditions must all hold for it to be worthwhile. First-request latency is visible to users, as in chat, voice or interactive products, not background jobs. The shared prefix is large enough that a cold write is noticeably slow. And a moment exists before traffic to send it, such as app startup, worker boot, post-deploy or the start of a scheduled window.